**Getting Claude API reference material while working in Claude Code**

When a project's code imports `anthropic` or `@anthropic-ai/sdk`, Claude Code needs no extra step to pull in Claude API and Managed Agents reference material matched to the project's language: Claude activates a bundled skill by itself on seeing those imports. That skill is `/claude-api`. Beyond supplying reference material, it runs specific workflows on request. At the Claude Code prompt, enter the skill name and then a subcommand; `/claude-api migrate`, for instance, starts the workflow for moving existing code to a newer model.